Two weeks before a city library launches its catalogue chatbot, the product owner asks whether it can use a new Claude capability that isn't in the standard API yet, and what could go wrong if it does.

The Claude API opens such capabilities through beta headers. Naming a beta in the `anthropic-beta` request header, or in the client SDK's `betas` parameter, gives a request access to experimental features and new model capabilities ahead of their arrival in the standard API.

The launch plan needs room for four risks. A beta feature can change in breaking ways, with notice. It can be deprecated, or removed altogether. Its pricing or rate limits can differ. Some regions may not have it. The library team can check region, cost and limits first, and follow the release notes for updates to the feature.